**Q: I added a new skill to our plugin and the version upload came back with a 409. I looked through the Plugins API and can't see anything with that name, so what is it colliding with?**

It's colliding with an organization skill that the Plugins API doesn't list, which is why your search came up empty. In the Claude Enterprise Plugins API, Create Plugin Version (`POST /v1/organizations/plugins/{plugin_id}/versions`) refuses an upload with HTTP 409 and the error code `skill_name_taken` when two conditions hold: the Plugin is in the organization's library marketplace, and the new version adds a skill that has the same name as one of those unlisted organization skills. The code appears in `error.details.error_code`, and the response tells you which name clashed in `details.skill_name`.